**`thread_not_found` caused by the new messages**

`thread_not_found`, a 404 code on Claude API message threads (beta, `message-threads-2026-08-12`), can arise when a continue request adds content the stored conversation can't take. Examples are the first image in a conversation that had none and, with async tools, a `tool_result` block with `status: "running"` or a later `tool_result` for such a call. Send those async results with the full conversation in a new create request, which accepts every result a request without `thread` accepts. A similar block in a later request can raise the error again.